**Running Claude Science code through the Claude desktop app**

The Claude desktop app lets Claude Science run code on your own computer, an option meant for smaller jobs. It keeps data loaded longer than the cloud does. On Enterprise, the admin must turn it on first. On a Mac or Windows PC, the code runs by default in a virtual machine, which keeps it separate from your other software and from files you haven't added.